**Questions and answers: cease-and-desist and preservation letters in /demand-draft**

*What is /demand-draft?*
It is a skill in the litigation-legal plugin of Anthropic's claude-for-legal repository that has Claude draft demand letters for attorney review. When no seed doc (a provided template letter) is available, it works from built-in skeletons.

*How does the cease-and-desist skeleton begin?*
It names the parties and identifies the right asserted, whether trademark, copyright, contract or common law. The infringing acts follow, with dates and evidence.

*What does it ask the recipient to do?*
The recipient is told to cease immediately, remove, account for past use and confirm compliance in writing. The letter sets a compliance deadline and lists consequences: litigation, injunctive relief, statutory damages if applicable, and fees. A preservation demand covering documents, metadata and systems related to the alleged conduct precedes the signature block.

*How does a standalone preservation demand differ?*
It describes the anticipated dispute, then defines scope by categories of documents, data, systems and communications, names custodians, and gives a date range. It states the affirmative obligation to suspend auto-delete and preserve metadata and devices. It warns of the consequences of spoliation (adverse inference, sanctions, fee-shifting), requests acknowledgment and ends with a signature block.

*What if a date or infringing act is unconfirmed?*
Every factual assertion has to map to a document, date or witness. Anything not yet verifiable is marked `[VERIFY: specific claim]`.

*Will Claude supply the statute behind a damages claim?*
The skill says not to invent citations. Legal authority goes in as `[CITE: statute/section/case]`, and any authorities the user gave in the intake are used faithfully.